Ex Parte's connector for Claude has five tools beyond `find` and its `get_` and `list_` tools. They are `download_document`, `load_context`, `read_context`, `read_context_file_page` and `bookmark_status`. The connector is a Claude marketplace plugin that lets Ex Parte Enterprise users research U.S. patent litigation and read existing reports and available source documents.